A second-shift lead reads that a job is being pushed onto his shift and wonders whether anyone confirmed he has a qualified person to run it. The `daily-production-report` skill in Anthropic's Claude for Manufacturing plugin tells Claude to state what a reschedule proposal did not check.

A move traced through due dates but not through tooling availability, operator certification or material on hand is a partial check. The example in `reschedule-scope.md` includes: "Not checked: whether cell B has the fixture, whether second shift has a certified operator for 4402, and material availability. Worth confirming those before committing."

Listing what was and was not checked lets a scheduler accept or reject without rebuilding the analysis, and shows how much of their own judgment is still required. A bare proposal, the file says, gets either over-trusted or ignored.